`dart-collect-coverage` is one of the skills included in the Dart and Flutter plugin for Claude, which is the official Claude plugin for Dart and Flutter. The skill does two things: it collects coverage using the coverage package, and it creates an LCOV report. The plugin that contains it is listed in the Claude plugin marketplace.